**What are the steps for OpenTelemetry SDK tracing with Claude, and what's the catch?**

The setup happens in your code and has two parts: install the Anthropic SDK, then register an OpenTelemetry tracer provider. No permission is required for SDK tracing, unlike API tracing, which needs Admin.

The limit is coverage. SDK tracing sees only clients that use the Anthropic SDK. If another part of your system reaches Claude some other way, for instance through the OpenAI SDK, those calls fall outside it. For that traffic, use API tracing, which covers any client and is set up by adding a destination in the Claude Console or with the Admin API.